To get stock answers from `claude-opus-5-6` that draw on both reasoning and looked-up data, a program does three jobs. It tells the Claude API that adaptive thinking and a tool are both in play, through the `thinking` and `tools` parameters of one request. It runs each tool call in a loop and sends back what the tool returned. It also keeps every assistant response intact in `messages`, reasoning blocks and all, since edited or rebuilt thinking blocks bring a 400 error. Anthropic's tutorial "Build an agent that thinks across tool calls" assembles these three parts into an inventory agent.